**Worked example: pricing a Claude Sonnet 5.5 workload**

A team summarizes support tickets with Claude Sonnet 5.5. One run consumes 10 million input tokens and produces 2 million output tokens. Prices are quoted per MTok, meaning per million tokens.

*Step 1: base price.* Claude Sonnet 5.5 charges $2 / MTok for input and $10 / MTok for output. Input costs 10 × $2 = $20 and output costs 2 × $10 = $20, for a total of $40.

*Step 2: Batch API.* Batch requests get 50% off both input and output, so the same run costs $20.

*Step 3: prompt caching, considered separately.* Claude Sonnet 5.5 has three caching prices: $2.50 / MTok for a 5-minute cache write, $4 / MTok for a 1-hour cache write, and $0.10 / MTok for a cache read. If 8 million tokens are served as cache reads, they cost $0.80, compared with $16 at the base input price. The writes that fill the cache are billed at their own rate. The shared prompt must also reach 512 tokens, the minimum cacheable length on Claude Sonnet 5.5.

*Step 4: do not reuse the ratio on other models.* The $0.10 figure is 5% of the $2 input price. The 5% rate covers Claude Sonnet 5.5, Claude Sonnet 5.6, Claude Opus 5.5 and Claude Opus 5.6. Claude Fable 5.2, Claude Mythos 5.2, Claude Fable 5.1 and Claude Mythos 5.1 read from the cache at 2.5% of base input price, and other models at 10%.